**Foundations of a Human-Agent Team: The First Two Weeks**

A human-agent team is a group in which people and an AI agent work together in a shared space. Claude Academy's course on building effective human-agent teams offers a getting-started checklist for such a team's first two weeks, and its guiding advice is short: start soon, but start small.

*Starting small* has a concrete shape. The team picks one collaboration space, three to five people and one agent. That small group should have a project to complete together. Teams whose members already have high trust work best for this initial experimentation.

*Working in the open* is another foundation. Every way the team works should be open and shared by default. When a decision is reached in a meeting or in a direct message (DM), someone posts it the same day. The reason lies in how an agent takes part: anything that isn't written down and accessible doesn't exist for it. Four people may leave a call knowing that a deadline moved, while the agent knows nothing of the change until it is posted where the agent can read it.

*A shared goal* rounds out the foundations. The course calls it a north star, meaning an ambitious goal that is measurable. People set the north star, and agents help work towards it. The team writes it down and pins it where the agent can read it.

Few of these practices are new. Claude Academy observes that most of them were healthy team habits long before agents existed, and that what agents change is the price of neglect: the habits become costlier to skip.